An IT manager at an events company learns over lunch that several planners have been using chatbots they signed up for themselves. His team spent months securing the company's approved agents and had never heard of these tools.

This is Shadow AI, as Anthropic's "Zero Trust for AI agents" guide describes it: employees adopting or using large language model (LLM) tools without IT awareness or approval. The guide calls it a particular risk because such use bypasses every control in the Zero Trust framework. The input validation, output filtering and rollback procedures that his team set up for the approved agents are among those controls.

The guide places the response in governance. Addressing Shadow AI is part of the Foundation tier's documented acceptable use and incident response policies, alongside defining acceptable AI use cases and prohibited activities and documenting who approves agent deployments.